A developer adding browser automation to a Claude API request doesn't write tool names, descriptions or input schemas for the browser actions. Anthropic has already defined them as a fixed set of member tools, and one item in `tools` brings in the set. What the developer does write is the code that carries out each call. This arrangement is called a client toolset, and it exists as `browser_toolset_20260801` for browser use and `computer_toolset_20260801` for computer use.